`Alert` and `Forecast` are the two structured output types of the example Model Context Protocol (MCP) weather server written in Rust with `rmcp`. The `get_alerts` tool returns an array of `Alert` items, each with five string fields: `event`, `area`, `severity`, `description` and `instructions`. A top-level array of this kind is first allowed in MCP revision 2026-07-28. The `get_forecast` tool returns one `Forecast` object, whose periods are ordered soonest first:

```rust
#[derive(Debug, Serialize, JsonSchema)]
pub struct Forecast {
    latitude: f32,
    longitude: f32,
    periods: Vec<Period>,
}
```